**Q: We're moving a `claude-sonnet-5-5` service from the Claude API to Claude Models on Google Cloud (Anthropic managed). Our Resumable Messages config has `server_timeout_minutes` at 45. Can it stay?**

Lower it to a value from 15 to 29. The field generally accepts integers from 15 to 60, but on this platform a request can end after 30 minutes, and then it has no resumption token for continuing the turn. A setting under 30 lets the turn pause first. The field sits at the top level of the request and needs the Resumable Messages beta header, `resumption-2026-10-08`:

```json
"server_timeout_minutes": 25
```

A request that reaches this timeout normally ends in a 200 response with `stop_reason: "server_timeout"`, sometimes earlier than the value you set. If it has a token, resume it as you would a `max_tokens` stop.